**Compacting a conversation that has async tool calls**

To compact a long Claude Messages API conversation that uses async tools, choose compaction at a token threshold. The on-demand route, which sets the `compaction` parameter, fails with a 400 error whenever a running result or a late result appears in `messages`. Waiting until all the async calls finish doesn't remove the error, because those results are still in the conversation. The supported route is separate from that parameter: the `compact_20260112` edit.